Day one is when an organization can already connect its systems so that Claude Cowork does real work, according to Anthropic. That connection opens a sequence that continues with a first deliverable, a skill that encodes what worked, and bundling and sharing. The day-one claim comes from Anthropic's guide "Deploying Claude across your organization," which describes the connection as possible at that point.